`/voice tap` and a modifier-combination binding are the two ways to skip the warmup in Claude Code voice dictation's hold mode. The warmup is the brief wait before recording begins while `Space` is held. Running `/voice tap` switches to tap mode, where a tap starts the recording. Alternatively, rebind the dictation key to a modifier combination like `meta+k`; modifier combinations start recording on the first keypress.